**Q: I searched Zoom's Contact Center scope names for "address book" and came up empty. What are those scopes called?**

They are named after contacts. Zoom Contact Center address book information falls under two classic OAuth scopes, as listed in the scopes reference of the Zoom plugin's oauth skill (anthropics/knowledge-work-plugins).

`contact_center_contact:read:admin`, described as "View address book information", gets and lists address books, address book units, contacts and custom fields. Its APIs include List address books, Get an address book contact and List a contact's custom fields.

`contact_center_contact:write:admin`, described as "Update address book information", creates, updates and deletes address books, units, contacts and custom fields.